Teachers sometimes link a whole module or a unit's teacher edition when they want one lesson adapted into tiers. Fetching that URL would bring the entire document into the conversation, and anything larger than a single lesson is too big for it. The workaround relies on the details in the teacher's own request, checked with the teacher, on the reasoning that knowing the topic, the grade and the standard is a sufficient starting point. Claude receives this guidance in Step 1 of k12-lesson-differentiation, a skill in the anthropics/k12-teacher-skills repository on GitHub.